**Do I have to set `inference_geo` on every agent in my team, or is setting it on the lead enough?**

Setting it only on the lead isn't enough. In a Claude Managed Agents multiagent session (beta), the inference geography pin lives in each agent's own config as `model.inference_geo`, and the pins have to be uniform across the roster, which is the list of agents the coordinator can delegate to. Two arrangements are valid. Either the coordinator and every roster member carry the same value, or none of them has a pin at all. A pinned coordinator with an unpinned reviewer breaks the rule, and so does a team whose members are pinned to two different values. The API answers a mismatched roster with a 400 validation error.